A member may already have a service connected on their claude.ai account that isn't part of the Slack channel's admin-configured setup. Claude Tag, on Team and Enterprise plans, can still draw on that service, with two conditions. The member has to allow it first, and Claude applies it to requests that this member makes. Connectors that come from a member's claude.ai account in this way are known as personal connectors.